While drawing an architecture diagram for a code review service, an engineer labels every piece of agent-written code as sandboxed. A colleague asks whether that label is true everywhere on their self-hosted Claude Managed Agents server.

There is one exception. With dynamic workflows (beta), an agent writes a script that starts many agents and combines their results. That script runs inside the server's own process, and it is the only agent-written code that does.

The script is still restricted. An interpreter keeps it from reaching files, the network, other programs, environment variables, credentials, and other sessions. However, no sandbox surrounds the interpreter itself. The diagram should therefore show the workflow script inside the server process. If the team doesn't allow agent-written code outside a sandbox, it can turn dynamic workflows off; they are on by default.